# Handover memo for a new administrator of Claude in Microsoft Foundry

You are taking over the Azure subscriptions that our teams use to call Claude through Microsoft Foundry. Four points explain how data handling works there.

**Two companies' terms are in force.** Anthropic's data use terms apply to the calls to Claude. Microsoft's terms also apply, to our use of Foundry. This is true for Hosted on Azure and for Hosted on Anthropic, the two hosting options.

**Anthropic receives account identifiers.** Every Foundry call comes with identifiers for the Azure account, supplied by Microsoft. The tenant, the subscription, and the Foundry resource that received the call are among them.

**Keep your records by subscription.** Anthropic configures retention for each Azure subscription. Legacy zero data retention (Legacy ZDR) and the HIPAA configuration, part of the HIPAA readiness arrangement for protected health information, are each enabled on a subscription. A Claude Console organization's retention settings, ZDR of any kind included, have no effect on Foundry calls.

**The right contact depends on the question.**

| Topic | Contact |
|---|---|
| A subscription's retention settings | Anthropic account team or Microsoft seller |
| Requesting Legacy ZDR | Anthropic account team or Microsoft seller |
| Requesting the HIPAA configuration | Anthropic account team |
| Qualifying to use Covered Models with zero data retention | Anthropic account team |

Covered Models, in the last row, are models that require 30-day data retention unless the customer qualifies to use them with zero data retention.